The function coloring problem accounts for half of the reasoning behind one design decision in the Anthropic Java SDK, the Java library for the Claude API. It makes a certain Java feature tedious to propagate and a poor fit for lambdas. The other half is verbosity in handling and a tendency to encourage error handling at a layer that cannot do anything about the error. The feature in question is the checked exception, which the SDK does not use.